**Decision guide: does Circuit Diagram Maker fit the job?**

Four questions help in deciding whether Circuit Diagram Maker, a plugin in the Claude marketplace, matches a task.

**1. Is the goal a drawing of a circuit?** The plugin's circuit-diagram-maker component is meant, by its own description, for cases when a person wants a wiring diagram, a schematic or a circuit diagram drawn. The user supplies a description of the circuit, and Claude produces the diagram.

**2. Does the circuit resemble the listed examples?** That component's description mentions resistors in series and in parallel, a battery with a switch and an LED, and circuits with a Raspberry Pi, an ESP32 or an Arduino. The listing's summary sets the range from a battery with an LED to an Arduino with sensors.

**3. Is a printable file the right output?** The listing says that Claude delivers the diagram as a file to print, showing the wires, the parts and the values in the usual symbols.

**4. Must the result be tested or checked for safety?** If so, the plugin's drawing does not meet that need by itself. The listing warns that the drawing is neither tested nor checked for safety.

One further detail concerns what the plugin contains. Besides circuit-diagram-maker, it includes a second component named Pagespool for Schemdraw, and that component connects to api.pagespool.com. The marketplace page for Circuit Diagram Maker offers an "Add to Claude" link.